Tracing who can use each Claude add-on is a developer's job this week at a car rental company. Her report is right for the fleet-pricing tool but incomplete for a damage-notes helper that one branch manager built.

The Plugins API for Claude Enterprise organizations calls these add-ons plugins, and each plugin's `owner.type` says whose marketplace (container of plugins) it lives in. That field tells her where access is recorded:

- `organization`: installation settings say who can use it. Read them with `GET /v1/organizations/plugins/{plugin_id}/installation_settings`. The API can manage the plugin, except that one in a marketplace synchronized from Git cannot receive uploads or be deleted.
- `user`: the plugin sits in one member's personal marketplace, and its shares say who can use it. Read them with `GET /v1/organizations/plugins/{plugin_id}/shares`.

Both reads work with an Enterprise Admin API key that has `read:plugins`. The branch manager's helper needs the second call.